**Postmortem: one conversation router, two thinking retention behaviors**

*Summary.* A support tool built on the Claude API sent some conversations to Claude Sonnet 5.5 and others to Claude Haiku 4.5. Conversations on the first model kept `thinking` blocks from earlier assistant turns in context. Conversations on the second did not.

*Cause.* No request included `clear_thinking_20251015`, the thinking block clearing strategy of context editing (beta). In its absence each model class applies its own default:

- All prior thinking is kept by Claude Sonnet 4.6 and later, Claude Opus 4.5 and later, Claude Haiku 5.5 and later, and every Fable and Mythos model.
- Thinking is kept only for the turn in progress by Claude Haiku 4.5 and earlier, Claude Sonnet 4.5 and earlier, and Claude Opus 4.1 and earlier.

Claude Sonnet 5.5 falls in the first group and Claude Haiku 4.5 in the second.

*Why it was missed.* The team had already enabled the other server-side strategy, tool result clearing (`clear_tool_uses_20250919`), and assumed it covered thinking. The two strategies are configured independently, so the thinking default stayed in force.

*Fix.* Every request now includes `clear_thinking_20251015` with `keep` set explicitly, which overrides the per-model default. That is the recommended practice for code that spans model classes.

*Choosing the value.* The team weighed the strategy's trade-off: retaining more thinking blocks maintains reasoning continuity, while clearing them aggressively saves context space. They also noted that a single assistant turn may contain several content blocks when tools are used, and several thinking blocks under interleaved thinking, so one turn does not always mean one block.